A biostatistician is setting up a laptop for a colleague who will draft a drug trial plan, and she wants the participant-count math to have what it needs. The clinical-trial-protocol-skill in Anthropic's anthropics/life-sciences repository has Python dependencies for statistical sample size calculations. Its SKILL.md file lists them as required for Step 2, the Protocol Foundation step that generates protocol sections 1-6. She installs them with one command:

```bash
pip install -r requirements.txt
```

Two packages make up the list. The first is scipy >= 1.11.0, used for statistical calculations. The second is numpy >= 1.24.0, used for numerical operations. If the laptop already has older versions of either package, they fall below the minimums that the skill states.